**Glossary: terms you meet in Claude Desktop**

**Desktop extension.** A secure, installable package, built as a local MCP server, that links Claude Desktop to local files, calendars, emails, and messaging apps with one click. Extensions rely on code signing, keep sensitive data such as API keys in encrypted storage, and support enterprise policy controls.

**Extension directory.** The curated collection of verified extensions inside Claude Desktop, where filesystem access and iMessage are among the choices. In Settings > Desktop app, select "Manage" next to Extensions. The older Settings layout uses Settings > Extensions.

**Desktop extension submission form.** The route for a developer who wants a desktop extension listed in the directory.

**Developer portal.** The separate route for submitting a plugin or a remote connector.

**New Claude experience.** The version of Claude whose message box has no "Chat" and "Cowork" options. Claude Cowork is the feature for delegating complex, multi-step tasks, and in the new experience its abilities are available from any conversation, with tasks running in the cloud. A task that touches files or apps on your computer needs Claude Desktop to be open.

**Dictation.** Speaking a message instead of typing it. In Claude Desktop on Linux (beta), it works in chats, but the "Dictate a new chat message" shortcut isn't offered.

**Quick write (beta).** A Claude Desktop feature that Linux users on Free, Pro, Max, and Ultra plans can use to dictate in almost any app on X11.